**Q: Someone told me the Parallel plugin for Claude can look up flights and compare prices, but not for everybody. True?**

Yes, that matches what the Parallel listing in the Claude marketplace says. Its wording is "Eligible users can search flights and use Shopping for price comparison." So there are two features, flight search and Shopping, with Shopping being the one used to compare prices, and both carry the condition that the user be eligible.

That condition is attached to flights and Shopping. The plugin's basic functions are described differently: searching the web and reading pages are offered without an account, and deep research with citations calls for signing in.